**How do I actually get rid of a resource?** *I ran `git rm` on a skill directory and an old environment file, reapplied, and only got a warning.*

Removing the file isn't enough. `ant apply`, the `ant` CLI command that manages Claude API resources from files, leaves the resource in place and warns you. Add `--prune` to remove it:

```bash
ant apply --prune
```

What removal means depends on the kind. A skill is deleted, while other resources, your environment included, are archived.

Renames follow from the same rule. The new file name declares a new resource, and the resource created under the old name stays in place until you prune.